**Q: What does a useful memory file look like? I want a later session to know what's been covered as well as what was found.**

The Claude Cookbook's context engineering notebook shows one written through the Claude API memory tool (`memory_20250818`), which lets Claude keep files in a `/memories` directory across sessions. The file from the demo's first session began like this:

```markdown
# Comparative Notes: Four Model Organisms in Aging Research
## Source files read: /research/celegans_review.md, mouse_review.md, killifish_review.md, yeast_review.md
## Session status: COMPLETE — all four reviews read, notes synthesised

---

## 1. C. elegans (Caenorhabditis elegans)

### Lifespan
- Wild-type median: ~18 days at 20°C (N2 strain)
```

The header lists the files read and gives a status line, so a follow-up session can see the coverage. Structured per-organism sections follow with the findings themselves.